**Q: Want SingleStore on my own machine for development. Anything in the Claude Code plugin for that?**

Yes, the `/singlestore-local` slash command. It explains how to run SingleStore Free in Docker, the container tool, for local development. Its description uses the word "Explain," so think of it as the command that tells you how to run SingleStore Free in Docker. It is one of four commands in the official SingleStore plugin for Claude Code, whose listing names local Docker helpers as a feature. When you later want to migrate from a local SingleStore, the plugin's `singlestore-cloud-deploy` skill is meant for that case.